**Q: Quick one: can my hillclimb dashboard script for a Claude app hard-code "best = v4" and the error count?**

No. A results page that you write alongside the builder's `report.html` contains no hand-typed numbers. Run the report builder first, then have the script compute everything from the run's files:

- `_state.json` for the split and the best variant
- `results.jsonl` for results
- `errors.jsonl` for failures
- `vN/change.*` for what each variant changed

So "best" is read from `_state.json`, and the error count is computed from `errors.jsonl`. The dashboard also remains bound by every general rule for custom pages: one self-contained static file, an identifying header, all disk values escaped as data, and nothing loaded from the network.